**Q: So when the initiating-coverage skill reaches the valuation chapter of the final report, where does Claude actually get the material? I'm lost among all the files.**

Two files supply the text and tables. Phase D of Task 5 (Report Assembly), in Anthropic's financial-services repository, builds Section 4, Valuation Analysis, on pages 31-40, as a mix of copying Task 3's written analysis and inserting Excel data. Task 3 is the earlier valuation step.

For prose, Claude uses the Read tool on `[Company]_Valuation_Analysis_[Date].md` and finds the DCF Analysis, Comparable Companies and Price Target sections by their markdown headers. For tables, it uses the XLSX skill to read Task 3's valuation tabs. Those tabs were added to Task 2's model file, `[Company]_Financial_Model_[Date].xlsx`.